**An extra setup step for Microsoft Entra ID with Claude connectors**

Developers who put Microsoft Entra ID behind a remote MCP server as its OAuth authorization server have one more task than Claude's general discovery requirements call for. The Entra app registration has to include the MCP server's URL, entered as an Application ID URI. Skipping the entry breaks the Claude connector at the point where a token is requested, and the failure is reported with the code `AADSTS9010010`.